On her first day at a help desk, Lena receives a one-line complaint about a double charge. She wants Claude to size it up, and she wonders whether she has to fill in a form or reformat the message first.

She does not. The ticket-triage skill in Anthropic's customer-support plugin (repository anthropics/knowledge-work-plugins) is invoked as a slash command followed by free text, which may be the ticket text, the customer's message or a description of the issue:

```
/ticket-triage <ticket text, customer message, or issue description>
```

Lena can pass the customer's words along in quotation marks:

```
/ticket-triage "I was charged twice for my subscription this month"
```

She could also describe a problem in her own words, as in another of the skill's examples:

```
/ticket-triage Customer says their dashboard has been showing a blank page since this morning
```